An unfinished edit to an agent stays out of the next scheduled run, because the schedule goes on using whichever version is deployed while the change is tested. When a run does go wrong, its steps can be inspected one by one by opening it in the Console. Anthropic sales rep Shahboz Ibragimov reported these two properties in October 2026 while explaining how his agents run in the background on Claude Managed Agents.